**Restricting a workspace's inference traffic to one end customer**

A Claude Platform workspace can be set up so that inference requests are accepted only when they name one specific end customer. Requests that omit the customer's user profile ID, or that send another profile's ID, are then rejected. This behavior comes from attaching a user profile (the record Anthropic uses to attribute traffic to an end customer) to the workspace. Pass the profile's `uprof_` ID as `user_profile_id` when calling Create Workspace for a new workspace, or Update Workspace for an existing one.